The Anthropic Console includes tools for writing, evaluating, and optimizing prompts more efficiently. Anthropic ties these tools to its view that prompt quality plays a significant role in how successful a model's responses are for a given task. When it announced the upgraded Console, the company said the product already streamlined AI development through this set of prompt tools.